An instructional coach at a middle school has watched teachers use an AI assistant for lesson work, and before recommending it across her building she wants to see what sits underneath. She would like to read the actual material that shapes the assistant's teaching help, and she wants to know whether any framework exists for evaluating it.

Both are in the GitHub repository anthropics/k12-teacher-skills, titled "Agent Skills for K-12 Teachers." It holds the source code for the agent skills that are included with Claude for Teachers, along with the evaluation framework for those skills. The skill content lives in the `plugin/` directory and the evaluation framework in `evals/`. She can copy the whole repository to her computer with one command:

```
git clone https://github.com/anthropics/k12-teacher-skills
```